**Q: How does Datadog's Temper test for things like crashes and reordering, and can a failure be reproduced?**

Temper, Datadog's kernel for agent-written specifications, handles this in its deterministic simulation layer. That layer runs the actual production code path with seeded fault injection, covering drops, delays, reordering and crashes. Because the faults are seeded, failures reproduce exactly under the same seed.

A separate layer, randomized property testing, runs about a thousand pseudorandom action sequences and shrinks any violation to a minimal counterexample. These are two of the four independent layers every spec must pass before the kernel loads it, alongside symbolic reasoning and exhaustive state exploration.